A Claude Code user may want subagents to work at an effort level of their own rather than inherit the one the session uses. Version 2.1.316 (October 31, 2026) supplied a variable for that purpose, which takes effect in cases where no other effort level has been named. Its name is `CLAUDE_CODE_SUBAGENT_EFFORT`.